`docMetadata/LabelInfo.xml` holds a sensitivity label's GUID but not its name, and Office can store labels there once a tenant turns on co-authoring for files with sensitivity labels. A name rule (`mip_label_name`) in the Claude Office add-in's `access_policies` can't match a label stored only in that file. A `deny` by name alone then lets the file through, and an `allow` by name alone doesn't admit it. Each name rule should be paired with the label's `mip_label_guid` in the same resource, or each sublabel's GUID for a parent group. The build script warns when the GUID rule is missing.